A site reliability engineer is planning a fleet for Claude Code self-hosted environments (public beta, Team and Enterprise plans) and intends to copy the same registration secret file onto every machine that will run sessions. That file holds the environment secret, which can register runners and pick up any session queued on the environment, so it should stay off session-running hosts.

The preferred design uses on-demand runners, which an orchestrator launches. She should have them start on a different host from the orchestrator, so the secret remains on the orchestrator host.

If she must keep a fixed fleet of runners instead, she should treat the environment-secret file as readable by every session, and rotate the secret after any suspected session compromise.